**Security reviewer's question: if a workload swaps an almost-expired JWT for a Claude API token, does it walk away with a full hour of access?**

No. Workload Identity Federation caps the minted Anthropic token at twice the remaining lifetime of the identity provider's JWT. That bound keeps the token from outliving the upstream identity by more than a small margin. A JWT with 90 seconds left produces a token lasting at most 180 seconds, even when the federation rule's `token_lifetime_seconds` is at its 3,600-second default, because the lesser of the two limits applies. The exception is the 60-second floor: a JWT with 10 seconds remaining would compute to 20 seconds, but the token still gets 60.